`MCP server <name> is blocked by enterprise managed policy` is the message Claude Code gives for an MCP server that became blocked after the session had already started. It appears when the user selects **Reconnect** for that server, or turns it back on, in `/mcp`. Those two actions make Claude Code run its allowlist and denylist checks again.